**What do I change in an Express-based TypeScript MCP server before production? No browser clients will connect, so I figured I could skip `allowedOrigins`.**

Don't skip it. The Model Context Protocol (MCP) TypeScript SDK doesn't check the `Origin` header without that list, so pass an empty `allowedOrigins` list when no browser client connects.

To move beyond localhost:

- Pass `host`, `allowedHosts` and `allowedOrigins` to `createMcpExpressApp`. Both lists take host names without a scheme or port.
- Change the address given to `app.listen`.
- Set `NODE_ENV=production` so that Express doesn't send stack traces to clients.

If a reverse proxy on the same machine terminates TLS, keep listening on localhost and change only the accepted hosts and origins among those network settings.